**I'm new to procurement, and our agency wants to use Claude through its AWS or Google Cloud account. Who sends the bill, and how is the cost worked out?**

Your cloud provider bills you. Claude is available to government agencies as a managed service through Amazon Bedrock on AWS and through Vertex AI on Google Cloud. Usage there is typically pay-per-token, meaning the charge follows how much you use the model, at standard Bedrock or Vertex AI pricing. For the actual prices and any commitment requirements, contact your AWS or Google Cloud account team. When getting started, Anthropic advises working with both your Anthropic account team and your AWS or Google Cloud account team.